**Q: My Windows app using the Zoom Video SDK sets `audioOption.connect = true` when it joins a session. That's the normal way to get audio going, right?**

It is what the sample code does, but it's flagged as a problem. The production quality review in the "UI Integration Guide for Zoom Video SDK Windows", part of the Zoom plugin in Anthropic's knowledge-work-plugins repository, rates it a medium-severity issue in both the Win32 sample and the C++/CLI wrapper. Connecting audio during the join may miss audio callbacks. The review recommends turning the option off and starting audio later, by calling `startAudio()` in the `onSessionJoin` callback.

```cpp
// BEFORE (current - problematic)
sessionContext.audioOption.connect = true;  // May miss audio callbacks

// AFTER (recommended)
sessionContext.audioOption.connect = false;
```